**Choosing which model to pin for a 1M-context Claude Code session**

A session on Sonnet 5.5 or later, Opus 5 or later, or a Fable model gets a 1M context window by default on Microsoft Foundry, Amazon Bedrock, and Google Cloud's Agent Platform. Because a fallback for safety-flagged requests cannot have a smaller window than the session, the pinned model should default to 1M as well. Sonnet 5 and Opus 4.8 both qualify:

```bash
export ANTHROPIC_DEFAULT_OPUS_MODEL="<Opus 4.8 model ID>"
export ANTHROPIC_DEFAULT_SONNET_MODEL="<Sonnet 5 model ID>"
```

Each value should be an ID that Claude Code is able to match to its model.